**PAC script address on macOS**

The PAC (proxy auto-configuration) script address matters on macOS, which refuses to download the Claude Desktop on 3P sandboxed shell's copy from a plain `http://` address such as `http://pac.example.com/proxy.pac`. The app and the agent (the Claude Code engine) are still proxied as the script directs, but the shell that runs task commands gets no copy. macOS accepts plain `http://` only when the host is a name with no dot in it, a `.local` name, a loopback address, or a private-network IPv4 address such as `10.0.0.5`. Serve the script over `https://`.